Data files for tool categories are optional in anthropics/agent-sdk-workshop, the workshop repo for the Python Claude Agent SDK. A tool category is a group of `@tool`-decorated functions registered in the `TOOL_CATALOG` dict of `02-breakouts/_shared/tool_library.py` and backed by static JSON. When one of those files is missing, the tool returns empty results gracefully and does not crash. The behavior holds for every tool category in the repo.